The Zoho Invoice MCP connector, listed as a plugin in the Claude marketplace, works with five kinds of records: invoices, customers, estimates, expenses and payments. For these records, its marketplace listing says the connector can create, retrieve, update and manage them on behalf of an AI assistant.